**Q: I'm planning a trip and saw something called FlyBest Hotels in the Claude marketplace. What does it do, and will I have to pay to use it?**

FlyBest Hotels — AI Travel Booking is a plugin listed in the Claude marketplace on claude.com. Its purpose is to let you search for hotels for your trip and book them. As for cost, the listing describes the plugin as "Free to use." The same listing says the plugin compares live rates at luxury hotels, covering both public rates and travel advisor rates.